**How do I force Claude's first step to be a screenshot? I tried `tool_choice` pointing at that browser tool and the request bounced.**

Naming it in `tool_choice` isn't supported. With the browser use tool (`browser_toolset_20260801` on the Claude Messages API), a `tool_choice` of type `tool` that names `browser` or any member, such as `screenshot`, fails with `invalid_request_error` before Claude runs.

Other request-level settings trigger the same error. One is sending the `fine-grained-tool-streaming-2025-05-14` beta header; when you stream, each member's `input` arrives as one complete `input_json_delta`. Another is a duplicate in `tools`: a second browser toolset entry, or a different tool named `browser`. If you already have a custom tool with that name, rename or remove it.